The Owner of a consultancy's Claude Enterprise organization is tired of requests to create groups. He thinks of letting all twelve team leads build their own groups and roles.

The permission that allows this is Identity & Access set to Manage, chosen on the Permissions tab of a custom role, and it carries a warning. A role with it can create and edit groups and roles, including its own role definition. Members who hold it can therefore expand their own access. It should be reserved for trusted security and IT administrators.

Trimming it down isn't possible either, because an admin area is granted as all of View or all of Manage. The Owner should give Identity & Access "Can manage" to a small IT role under Organization settings > Roles, and set the team leads' role to "No access" or "Can view" for that area.